**Where the Client ID for the Claude LTI comes from**

A Client ID is needed for later steps of linking Canvas with Claude for Education, and Canvas generates it when the administrator clicks "Save" on the completed LTI key. Saving is followed by one more step: switching the key's state to **On**. Together, these close out creation of the Claude LTI Developer Key under Admin -> Developer Keys.